A warehouse-inventory agent works well until it dumps a huge export file to the terminal. The application forwards the whole output to Claude, and the request is rejected. The developer had assumed that the service would trim anything too long.

The Claude API leaves tool results at their full length, and it rejects a request that is oversized. An application that uses the Claude bash tool, through which Claude requests shell commands, must therefore cut long output down before placing it in the `tool_result` block. This Python function caps the line count and appends a notice with the total:

```python
def truncate_output(output, max_lines=100):
    lines = output.split("\n")
    if len(lines) > max_lines:
        truncated = "\n".join(lines[:max_lines])
        return f"{truncated}\n\n... Output truncated ({len(lines)} total lines) ..."
    return output
```

Shorter results also save tokens, since stdout, stderr and file contents all count as consumed tokens.